**Organization instructions and the WebFetch domain check in Claude Desktop**

Two workspace settings first shipped in Claude Desktop v1.37937.0 on 2026-08-25. An administrator who has organization instructions to supply writes them as a string in `organizationInstructions`. One who wants the domain check of the WebFetch tool skipped uses the boolean `skipWebFetchPreflight`. For a local file or bootstrap remote configuration, both go inside the `workspace` object with the same spelling that MDM uses:

```json
{"workspace": {"organizationInstructions": "<string>", "skipWebFetchPreflight": "<boolean>"}}
```